**Where does a cache breakpoint belong when thousands of separate chats share one system prompt?**

*Identical instructions and tool definitions go out on every Claude API call, and I inject the current date near the top.*

A repeated system prompt and tool set is the case for prompt caching, which reuses a request's unchanged prefix. Turn on automatic caching first. Add an explicit breakpoint, a marker at the end of the static prefix, when many independent conversations share that prefix, as yours do, or when layers of the prefix change at different rates. The date needs to move, because anything dynamic sitting above the breakpoint defeats the cache. Put that content in the user turn so the system prompt and tools stay the same from call to call.